Owen runs a small server that receives event notifications from Claude Platform and updates a project board. His TypeScript handler takes one generic identifier from every incoming payload and stores it in a variable called "thing", then works out what kind of resource it belongs to.

Webhook events carry clearer fields for this. Version 1.21.0 of the Anthropic TypeScript SDK, released on 2026-12-14, added named resource IDs such as `session_id` to webhook event data, so the field's name says which kind of resource the ID identifies. The same release deprecated `data.id`, the generic field that Owen's handler reads. With version 1.21.0 or later installed, he changes the handler to take `session_id` from the event data for events about a session, uses the corresponding named ID for other resources, and stops depending on `data.id`.